With "Your own server certificate" selected, a Claude Enterprise MCP tunnel deployment leaves out two parts: the setup component and the renewal job. You issue the certificate for the stack's proxy (`mcp-proxy`) from a dedicated certificate authority (CA), and the deployment never renews it. Track the expiry date of `tls.crt` and renew the server certificate yourself before that date arrives.